Museum staff use a small tool to draft audio-guide scripts, and its developer pinned two randomness dials long ago so that every gallery sounds alike. After the switch from Claude Haiku 4.5 to Claude Sonnet 5.6, each Messages API call fails with a 400 error. Resetting the dials to their defaults changes nothing.

Claude Sonnet 5.6 rejects any request body that contains the sampling parameters `temperature`, `top_p` or `top_k`, whatever their values. The fix is to delete the fields and describe the wanted tone and consistency in the prompt. Code written for Claude Sonnet 4.6, Sonnet 4.5 and Sonnet 4 needs the same cleanup.

The rule depends on the API version. Versions before `2026-10-21` are more lenient: they return the error only when a value isn't the default, or when `temperature` and `top_p` appear together.